After a colleague edited the setup script of a Claude Code cloud environment, Yuki went to the activity history expecting a diff she could revert.

The Claude Compliance API records the change without the content. In an `environment_updated` activity from `GET /v1/compliance/activities`, an `init_script` entry in `updates` marks a change to the environment's init script, which Claude Code calls the setup script. It has four fields: `previous_size_bytes` and `current_size_bytes` for the size in bytes, and `previous_sha256` and `current_sha256` for the SHA-256 digest, in lowercase hex, of the script's UTF-8 bytes. The script text is never recorded, so Yuki needs her own copy to restore it.

When no script is set, the size is 0 and the digest is that of the empty string. A `current_size_bytes` of 0 tells her that no script is set after the change.